Someone at a freight-insurance startup pasted `risk_detection.serve: false` as one flat line at the bottom of a config file, below an existing block with the same prefix. A colleague reviewing the pull request asks for a rewrite.

The file is the settings file of a self-hosted Claude Managed Agents server, and the key controls risk detection, the feature that flags risky agent sessions. Each dot in a key stands for a level of nesting. When the file already contains a section with that name, the key is added to it:

```yaml
risk_detection:
  serve: false
```

On Kubernetes, the settings belong under `config` in the existing `server` block:

```yaml
server:
  config:
    risk_detection:
      serve: false
```

The same nesting rule covers `risk_detection.retention_age` and `console.timezone`. Saving the file isn't the final step, because any changed setting must then be applied.